After prototyping a museum audio-guide writer on the Messages API, a developer moves it to Managed Agents. The agent already reads the exhibit links it is given, although nobody added that ability, and the setting that capped page reads in the prototype is nowhere to be found.

Both observations follow from how the web fetch tool, which retrieves webpages and PDFs for Claude, is enabled in each product. On the Messages API it must be requested: you add a `web_fetch` tool to the request's `tools`, as in this Python argument:

```python
tools=[{"type": "web_fetch_20260318", "name": "web_fetch"}]
```

In Managed Agents, web fetch is on by default as part of the agent toolset, so there is nothing to add. That form comes without `max_uses`, `citations` or `cache_control`. The prototype's cap was `max_uses`, which limits the number of fetches in a turn, and it does not carry over to Managed Agents.